Provider tiles in the Claude Console's Connect workload wizard, which sets up Workload Identity Federation, cover five identity providers: GitHub Actions, AWS, Google Cloud, Microsoft Entra ID and Kubernetes. Selecting a tile prefills the issuer URL pattern and the match fields that the provider's JWTs support, where match fields are the conditions an incoming token must satisfy. The **Custom OIDC** option serves any other standards-compliant provider, such as SPIFFE or Okta.